Two PDFs attached to the same hill-climbing eval can be handled differently purely because of size. A 500 KB document is inlined into the report, while a 10 MB one stays behind a download link, which keeps the report from ballooning. The dividing line in the claude-api skill's full viewer is about 2 MB per referenced file, and it governs what ends up embedded in `report.html`.